**The reviewer can open a case but not the conversation**

*Hi all, our reviewer on Claude Platform on AWS can pull up Safety Cases fine, but she can't read what the user actually typed or what came back. What did I forget?*

She is most likely missing `RevealAccountComplianceReviewItem`, which authorizes `GET /v1/compliance/review/items/{id}`. Among the IAM actions for the Safety Cases API (the API for reviewing messages flagged by automated safety monitoring), it alone allows reading the prompts and responses of flagged messages.

Think before adding it. The action is account-scoped, so it takes `Resource: "*"`, and you cannot restrict it to a single workspace or region. Grant it only if you trust her with every Safety Case and flagged message in your organization.